Running `console.log(response.content)` in a podcast producer's command-line tool fills the terminal with nested objects. All she wanted was Claude's plain answer about an episode brief stored with Claude Platform's Files API, the feature that lets a Messages API request reference an uploaded file by `file_id`.

The output looks that way because `response.content` is a list of content blocks, each with a `type`. In the TypeScript SDK, the answer is read by walking the list and printing `text` from the blocks whose type is `"text"`:

```typescript
const response = await client.messages.create({
  model: "claude-opus-5-6",
  max_tokens: 16000,
  messages: [
    {
      role: "user",
      content: [
        { type: "text", text: "List the topics in this brief." },
        { type: "document", source: { type: "file", file_id: uploaded.id } },
      ],
    },
  ],
});

for (const block of response.content) {
  if (block.type === "text") console.log(block.text);
}
```

`uploaded` is the result of `client.files.upload` (SDK 0.119.0 or later, no beta header).